**Zoom Chatbot API token: does a user have to go through an authorization_code login first?**

No. According to the Team Chat skill in the partner-built Zoom plugin (in Anthropic's knowledge-work-plugins repository), the Chatbot API uses the client credentials grant. You POST to `https://zoom.us/oauth/token` with an `Authorization: Basic` header containing the base64 encoding of `CLIENT_ID:CLIENT_SECRET`, a `Content-Type` of `application/x-www-form-urlencoded`, and the body `grant_type=client_credentials`. The token comes back in the response's `access_token` field.

```javascript
async function getChatbotToken() {
  const credentials = Buffer.from(
    `${CLIENT_ID}:${CLIENT_SECRET}`
  ).toString('base64');

  const response = await fetch('https://zoom.us/oauth/token', {
    method: 'POST',
    headers: {
      'Authorization': `Basic ${credentials}`,
      'Content-Type': 'application/x-www-form-urlencoded'
    },
    body: 'grant_type=client_credentials'
  });

  return (await response.json()).access_token;
}
```

The `authorization_code` flow belongs to the separate Team Chat API, which sends messages as a user.